Yuki manages an engineering team whose members already use a chat assistant in the browser. When someone proposes adopting Claude Code, she asks what it does that a chat window cannot.

Claude Code combines four agentic pieces inside the terminal. An agentic loop has Claude gather context, take action and verify results, repeating until the work is complete. A managed context window is compacted automatically when it reaches its limit. Tools, such as file reading and web search, let it execute code instead of only returning text. Configurable permissions, with modes like Manual, Accept edits, Plan mode and Auto mode, control what it may do without asking. Together these let Claude Code read the team's codebase, act on it and check its own work, which is what makes it fundamentally different from a chat window.